Every Monday, a retail operations manager's weekly report job is supposed to run unattended, and every Monday she finds that it has dropped back to asking for approvals. She dismissed the notice last week and assumed it was a one-time glitch. She uses a scheduled task in Claude Desktop on third-party (3P), connected through her company's LLM gateway.

The repeat is expected. A scheduled task keeps its stored mode, so if that mode is Auto and the task's model doesn't support Auto mode, each run switches to **Manual** again. The accompanying message is `Auto isn’t available for this task. Switched to Manual.` or `Couldn’t switch to Auto.`, which means Claude Code can't run Auto mode for the task. The remedy is to pick a model that supports Auto mode, and then pick **Auto**.